**Why does Claude's web search return a 400 telling me to set `allowed_callers`?**

*Upgraded the tool type to `web_search_20260209`, now getting a 400 about `allowed_callers`. What changed?*

The default caller changed. From `web_search_20260209` onward, search runs from inside code execution to perform dynamic filtering, where Claude's code trims results before they reach the context window. A model that lacks support for programmatic tool calling can't use that route and must call search directly. If you omit the setting for such a model, the Claude API responds with a 400 error instructing you to add it. The fix goes on the tool:

```json
{"type": "web_search_20260209", "name": "web_search", "allowed_callers": ["direct"]}
```

The same setting serves anyone who simply wants a newer tool version with dynamic filtering switched off.